To approve a held action, a car-wash franchise's PHP tool closes its live connection, sends the agent a chat line saying "go ahead", and reconnects. The agent is updating price boards, and the developer wants a proper way to answer.

Claude Managed Agents has a dedicated event for this, the tool confirmation. In the PHP SDK it is built with `ManagedAgentsUserToolConfirmationEventParams::with()`, taking `result` (`'allow'` or `'deny'`) and `toolUseID`, the `id` of the tool-use event that asked. It can be sent from inside the loop while the stream stays open:

```php
use Anthropic\Beta\Sessions\Events\ManagedAgentsUserToolConfirmationEventParams;

if (in_array($event->type, ['agent.tool_use', 'agent.mcp_tool_use'], true)
    && $event->evaluatedPermission === 'ask') {
    $client->beta->sessions->events->send($session->id, events: [
        ManagedAgentsUserToolConfirmationEventParams::with(
            result: approve($event) ? 'allow' : 'deny',
            toolUseID: $event->id,
        ),
    ]);
}
```

The developer writes `approve()`, which denies when the run is unattended. The call as shown needs SDK 1.0.0 or later; earlier versions require `type:` on most `::with()` calls.